Priya has just joined a logistics company as an analyst. On her first morning she is given access to the company database and told that the shipping numbers are "in there somewhere." She doesn't know which tables exist, what they hold, or how big they are.

The `/explore-data` skill covers this situation. It belongs to the Data Analyst plugin in Anthropic's knowledge-work-plugins GitHub repository, and it gives SQL patterns for discovering a schema when a data warehouse is connected. Three patterns are written for PostgreSQL: one lists the tables, one shows column details, and one shows table sizes. A fourth is a general row-count pattern, run once per table.

Priya installs the plugin:

```
claude plugin marketplace add anthropics/knowledge-work-plugins
claude plugin install data@knowledge-work-plugins
```

She connects her warehouse's MCP server, since these patterns are meant for use with a connected warehouse, and runs `/explore-data` with a table name.